Scrolling back through his lead session, a QA engineer spots `Only a teammate can approve a shutdown request` and assumes the researcher in his Claude Code agent team is still running. It may already be gone.

When this refusal lands in a lead session, it goes back to Claude along with the instruction to send a `shutdown_request` instead, and the turn continues. So the first step is to check whether the teammate has since shut down. An interactive lead session shows `<name> has shut down.` once the teammate approves a shutdown request, which here would be `researcher has shut down.`

If the teammate is still running, he types a request at the lead's prompt:

```text
Ask the researcher teammate to shut down
```